**Q: Who is Claude Academy's MCP server course for?**

It is meant for developers who want to connect Claude to an API. The course, found at academy.claude.com/courses/build-an-mcp-server, covers building an MCP server, where MCP is the open-source Model Context Protocol standard and the server links Claude to an API you have access to. A good fit is a developer whose team has built an API and who wants Claude to use it in chat, in Claude Code, or in apps built with the Claude API. The course expects that you can read Python and have called an HTTP API before.